"Telehealth mobile room" is the first of five Android scenarios in the video-sdk skill of the Zoom plugin, a partner-built Claude plugin in Anthropic's knowledge-work-plugins repository. It describes a Zoom Video SDK app with two participants, a patient and a provider, who join by appointment topic. The app then renders controls that are specific to each participant's role, covering mute, video and share.